**Q: Agent view in Claude Code runs my parallel sessions in the cloud and has Claude kick them off for me, right?**

No on both counts. Agent view, the research preview screen opened with `claude agents`, runs its background sessions on your own machine, and you are the one who dispatches each session by entering a task.

What you're describing is Projects. With Projects, Claude starts and tracks parallel sessions in the cloud from one conversation. The choice comes down to where the work runs and who launches it: pick agent view for local sessions that you start yourself and monitor from one screen, and pick Projects when you want Claude to start and follow cloud sessions from a single conversation.